**The `key` argument of `$.settings.read` (Claude Code mods API)**

`key` narrows `$.settings.read`, on the mods API (`$`) of a Claude Code mod, to one setting's value. Alone, it reads that key from the merged settings. Combined with `source`, it reads the key from that one settings source. In both forms the result is `undefined` when the key isn't set. The argument must be the exact name of one top-level key, not a dotted path into a nested object, and it requires Claude Code v2.1.304 or later.

```javascript
const merged = await $.settings.read({ key: 'spinnerTipsEnabled' })
const user = await $.settings.read({ key: 'spinnerTipsEnabled', source: 'user' })
```